Before any CLAUDE.md file can be scored, the files have to be found. A single `find` call covers this, looking from the current directory for `CLAUDE.md`, `.claude.md` or `.claude.local.md`, discarding error output and capping the list at 50 entries:

```bash
find . -name "CLAUDE.md" -o -name ".claude.md" -o -name ".claude.local.md" 2>/dev/null | head -50
```

This command is Phase 1, Discovery, of the claude-md-improver skill in the CLAUDE.md Management plugin (GitHub repository anthropics/claude-plugins-official).